**Which Activity Feed events should I watch to catch edits to a Claude Tag credential's name, hosts, or paths?**

Watch two. `ccr_agent_proxy_credential_updated` lists what changed in `updated_fields`:

| Credential field | Name in `updated_fields` |
| --- | --- |
| `display_name` | `display_name` |
| `allowed_hosts` | `host_constraint` |
| `auth` | `auth` |

Paths are handled by the rule event. Editing only `path_prefixes` records `ccr_agent_proxy_rule_updated` and no credential event, while a change to the hosts records both. In the rule event, the credential's `id` is in `injected_credential_id`.

`updated_fields` is empty if your organization uses a customer-managed encryption key or couldn't be checked for one. The Claude Tag API is in beta and limited to Claude Enterprise organizations.